**OpenTelemetry destinations in the Anthropic Terraform provider**

The Anthropic Terraform provider, published as `anthropics/anthropic` and in public beta, manages an Anthropic organization and its Claude Managed Agents resources as code. Among its data sources, which look up existing objects so that a configuration can read them, is `anthropic_beta_telemetry_destination`. It reads an OpenTelemetry destination.

A destination brings together four things. The first is an OTLP/HTTP endpoint, meaning an address that accepts the OpenTelemetry protocol over HTTP. The second is the set of request headers that accompany every delivery to that endpoint. The third is a choice about what the exported spans, the units that make up a trace, contain. The fourth is the set of workspaces that the destination covers.

Ownership sits at the organization level: a destination belongs to an organization, while coverage is expressed in terms of workspaces. The routing rule follows from that. Spans from a workspace go to every enabled destination that covers the workspace, so a workspace covered by two enabled destinations exports to both.

The data source takes little input. Its single required argument is `destination_id`, a string ID of the form `tdst_...`. Its single optional argument is `betas`, a list of strings sent in the `anthropic-beta` header in addition to the provider's own `betas`.

Everything else comes back as read-only attributes, ten in all: `created_at`, `delivery_health`, `display_name`, `endpoint_url`, `header_names`, `id`, `state`, `traces`, `updated_at` and `workspaces`. The `display_name` attribute is a human-readable name and is null when none was set.